The merge queue job of the pull request review crew (`pr-review-crew`, anthropics/claude-quickstarts) checks out the default branch and nothing else. It has no model key and executes none of the pull request's code. Under the hard gate, where `gate.yml` moves the `review-crew / people` check to your own GitHub App, the queue job in `gate.yml` does this work with your App. That job starts after the regular queue job's run and runs from the default branch, which keeps the App's key away from the queue's branch, where the pull request's code lives.